**Q: `connector_name` is the default sort, so why does adding it explicitly break my grouped connector usage request?**

Because the Claude API's beta Get Connector Usage endpoint (Claude Enterprise plan, `read:analytics` key) rejects that combination. Sending `order_by=connector_name`, or sending `order` without `order_by`, returns 400 if the request also has `group_by[]` or a filter on `product`, `rbac_group_id` or `user_id`. Both of these fail:

```
GET /v1/organizations/analytics/connectors?date=2026-03-10&group_by[]=product&order_by=connector_name
GET /v1/organizations/analytics/connectors?date=2026-03-10&filter[]=product:chat&order=desc
```

In the first, remove `order_by=connector_name`; in the second, remove the lone `order`. A filter on `connector_name` is not among the filters that trigger this 400.